For a subtitle translation studio, a Ruby developer is mirroring Claude API message batch IDs into a local database. She wants one database write per group of results, and an item-by-item iterator gives her no obvious place to commit.

Manual paging in the Anthropic Ruby SDK exposes those groups. `anthropic.messages.batches.list(limit: 20)` returns a page object, and the page's items are in `page.data`. The first batch's ID, for instance, is `page.data[0].id`. After handling a page, `next_page?` reports whether another one follows, and `next_page` fetches it.

```ruby
anthropic = Anthropic::Client.new
page = anthropic.messages.batches.list(limit: 20)

loop do
  page.data&.each { |batch| puts(batch.id) }
  # commit this page's IDs here
  break unless page.next_page?
  page = page.next_page
end
```

The check comes after the processing step, so the final page is handled before the loop exits. Where page boundaries don't matter, `page.auto_paging_each` fetches further pages automatically.